A product marketer at an outdoor equipment maker is preparing the launch of a new tent line. He needs to record fresh statements about the brand, add subjects and questions to track, sign off on an outline and get an article written and adjusted. He wants to check which named actions are available in Claude before he starts.

The AthenaHQ plugin for Claude lists tools for creating, editing and approving items in AthenaHQ, a platform for measuring and improving how brands appear across AI answer engines. They include:

- `add_brand_facts`
- `approve_brief`
- `create_content`
- `create_location`
- `create_pillar`
- `create_prompts`
- `create_saved_view`
- `create_topic`
- `edit_content`

For his launch, `add_brand_facts`, `create_topic` and `create_prompts` relate to the plugin's workspace management, while `approve_brief`, `create_content` and `edit_content` relate to its content workflows for briefs, drafts and content.